**Do the MCP tunnel containers run as root? And why does the number 65532 keep turning up in the Claude Enterprise Docker Compose setup?**

They run as user and group `65532:65532`. All three services (`setup`, `mcp-proxy`, `tunnel-client`) merge one YAML anchor with `<<: *hardening`. Besides the user, it sets `read_only: true`, drops every capability, applies `no-new-privileges:true` and limits logs:

```yaml
x-hardening: &hardening
  user: "65532:65532"
  read_only: true
  security_opt:
    - no-new-privileges:true
  cap_drop:
    - ALL
  logging:
    options:
      max-size: "10m"
      max-file: "3"
```

The number appears again when you create the host's `data` directory, which gets the same owner and group with mode `0700`:

```bash
sudo install -d -m 0700 -o 65532 -g 65532 data
```